**Everything we run lives in AWS. Would moving from Bedrock to bedrock-runtime unlock the tool runner for Managed Agents?**

No, that move leaves your coverage unchanged. Amazon Bedrock and Amazon Bedrock (bedrock-runtime) both offer the Claude SDK tool runner for the Messages API only, in beta and for all models. The AWS offering with tool runner support for Managed Agents is a third one, Claude Platform on AWS. There, both the Messages API and Managed Agents are supported in beta for all models.

Check your language as well as your platform. With Managed Agents, the helper is the session tool runner, which executes your tools for a session's custom tool calls, and it ships in the Python, TypeScript and Go SDKs.